`savedFilters`, `description` and `globalSearch` are three single-value query parameters of the TRES Finance ledger URL. The tres-ledger-link skill, part of the TRES Finance plugin for Claude Code, lists them together. `savedFilters` holds one saved-filter ID, while `description` and `globalSearch` each hold a single string. The skill's worked example for opening a specific saved filter looks like this:

```
https://<subdomain>.tres.finance/ledger?savedFilters=12345
```